The `read:compliance_org_data` scope on a Claude Enterprise Compliance Access Key reaches beyond the Compliance API. Through the Admin API, it reads your organization's plugins and plugin marketplaces, including members' personal plugins and their files. It also reads the organization's connectors and members' connector requests (in beta). These reads identify members: they carry user IDs, and some carry names and email addresses.